Zero data retention (ZDR) is listed as "Not eligible" for Claude Managed Agents, the beta feature available on the Claude API and Claude Platform on AWS. The status has a single exception, which is self-hosted Managed Agents under Legacy ZDR. Both parts of that exception matter: the deployment must be self-hosted, and it must fall under Legacy ZDR. Managed Agents sessions are stateful resources whose transcripts remain until you delete them.